Ingrid has two proposals for how agent workflow instructions travel over the Model Context Protocol (MCP). One adds an optional capability to the spec, and the other would break existing implementations. She needs to tell her manager how many approvals each will take.

The Skills Over MCP Working Group (WG), which maintains the MCP Skills extension `io.modelcontextprotocol/skills`, uses three levels for technical decisions. Technical design within the group's scope is settled by WG consensus. Additive spec changes need WG consensus followed by Core Maintainer approval. Breaking or fundamental spec changes need WG consensus, then Core Maintainer approval plus wider review. Ingrid's first proposal is additive, so it passes through consensus and then Core Maintainer approval. Her second is breaking, so it takes those same steps and also goes through wider review.